Whenever the mapping from session events to chat messages changes in the assistant-ui × Claude Managed Agents quickstart, the reducer's golden-turn test should be run, and the command for it is `npm test`. Type checking with `tsc --noEmit` is done through `npm run typecheck`. Linting uses eslint, deliberately skips the copy-in `components/`, and is started with `npm run lint`. To see the app at http://localhost:3000, bound to localhost only, use the dev script:

```
npm run dev
```